**When `canUseTool` fires**

Once an application passes `canUseTool` (`can_use_tool` in Python) in its Claude Agent SDK query options, the callback fires when Claude wants to use a tool that nothing earlier in the permission flow has approved. The permission flow is the sequence of checks, including deny rules, the permission mode and allow rules, that comes before the callback. An exception applies: in some configurations Claude Code doesn't call the callback, and `dontAsk` mode is one of them.